Two things can be read about the configuration of an Anthropic Cloud environment through Terraform: the network policy it follows and how its package managers are configured. The network policy is in `networking`, and the package manager setup is in `packages`. Neither block can be set here, since both are read-only children of `config.cloud` in the `anthropic_beta_environment` data source from the public beta provider `anthropics/anthropic`.